One request or two? The question comes up when a slow job has finished and the user has typed something, both after Claude ended its turn on the Claude Messages API. Usually one is right: the job's late `tool_result` goes first and the user's words follow in the same `user` message. Two are right on a model that disregards the result more often in such company. There the result travels alone, Claude responds, and only then is the user's text sent. In async tools, the model needing that split is Claude Haiku 5.5.